**What `thread_not_found` can mean for async tools**

`thread_not_found` is the code on a 404 error that a continue request (any request after a message thread's first) can return when it sends an async tool result to the Claude Messages API. Having just used the thread doesn't rule it out. Certain threads accept no late results at all, and this error is the only way to learn that. Plan for it every time you send a late result.